**Q: What kinds of tools can I supply data for in the freeform breakout of the Agent SDK workshop?**

Anthropic's Agent SDK workshop (anthropics/agent-sdk-workshop) covers data for six tool categories in its freeform breakout: `knowledge`, `schedule`, `support`, `ops`, `code` and `memory`. Four of them are fed by JSON files that you place in `02-breakouts/freeform/data`:

- `knowledge`: `knowledge_base.json` and/or `documents.json`
- `schedule`: `calendar.json`
- `support`: `customers.json` and `tickets.json`
- `ops`: `services.json`, `alerts.json` and `runbooks.json`

The other two work differently. With `code`, you point `DATA_DIR` at a real code directory, and `memory` creates `memory_store.json` by itself at runtime.